**Token bill question: how do I stop a Managed Agents agent from fanning out on tiny jobs while still using workflow runs for big ones?**

Draw the line in the system prompt. A workflow run in Claude Managed Agents (beta) is a background program of many agents, and every agent in it uses tokens, so runs belong only on tasks that need them. Name the tasks in your domain that call for a run, and name the small tasks the agent should handle alone. A contract reviewer's prompt can read:

```text
You review contracts. When you're asked to review more than a few contracts, start a workflow run that reads them in parallel and combines the findings. Review one or two contracts yourself, without a run.
```

Swap in your own domain's large and small jobs. Runs require the `multiagent_20261001` type, which is not available on Amazon Bedrock.